**Q: File size limit in a Claude Code plugin hook: script or prompt?**

Use a script. The plugin-dev hook migration guide presents a size check as its example of validation that is purely mathematical or deterministic, which suits a command hook (a shell script) better than an LLM-evaluated prompt hook:

```bash
#!/bin/bash
# Check file size quickly
file_path=$(echo "$input" | jq -r '.tool_input.file_path')
size=$(stat -f%z "$file_path" 2>/dev/null || stat -c%s "$file_path" 2>/dev/null)

if [ "$size" -gt 10000000 ]; then
  echo '{"decision": "deny", "reason": "File too large"}' >&2
  exit 2
fi
```

The script tries `stat -f%z` first and falls back to `stat -c%s` if that fails. When the size exceeds 10000000, it writes a deny decision with the reason "File too large" to stderr and runs `exit 2`.